During exam week, a language-tutoring app's requests to Claude start coming back with errors whenever many students practice at once. The developer suspects the app is sending more traffic than it is allowed to. Since the company pays through Google Cloud, her first instinct is to ask Google.

The app uses Claude Models on Google Cloud (Anthropic managed): Anthropic runs the Claude API, and the app reaches it through a Google Cloud project. For this offering, Anthropic Support handles issues with Claude itself, including models, API errors, and rate limits. Her symptom involves both errors and possible rate limits, so she should contact Anthropic Support through support.claude.com/en/articles/9015913-how-to-get-support. A question about a model would go there as well.

Google Cloud Support is the contact when the matter is the Google Cloud account, access, or billing.